A tech lead has several coding agents working on one project and wonders where an agent's name, its task, its pull request and its reporting line are written down.

In the multi-agent-swarm plugin for Claude Code, as analyzed in the plugin-dev toolkit's plugin-settings skill, all of that lives in `.claude/multi-agent-swarm.local.md`. The YAML frontmatter at the top has seven fields: `agent_name`, `task_number`, `pr_number`, `coordinator_session`, `enabled`, `dependencies` (a list) and `additional_instructions`. The sample file fills them in this way:

```markdown
---
agent_name: auth-implementation
task_number: 3.5
pr_number: 1234
coordinator_session: team-leader
enabled: true
dependencies: ["Task 3.4"]
additional_instructions: "Use JWT tokens, not sessions"
---
```

Below the closing `---`, the markdown body holds the agent's task assignment. In the sample, the task is "Implement Authentication", with sections for requirements, success criteria and coordination notes.